Anthropic's "The Founder's Playbook: Building an AI-Native Startup" gives founders three questions to put to Claude in its diagnostic for the MVP (minimum viable product) stage. The first is "Is there a segment in this data responding differently than the rest?" The second is "Is the gap between designed value and experienced value a positioning problem or a product problem?" The third is "What would have to be true for the current product to find genuine PMF, and is that scenario realistic given what you're seeing?" PMF means product-market fit. The diagnostic is meant for founders who have finished three or more iteration cycles without meaningful movement toward their benchmarks.